**What are `current_value` and `desired_state` in Security posture, and are all controls evaluated the same way?**

In claude.ai Security posture, a control is one recommended setting or practice. It can have a current value, `current_value`, and a recommended value, `desired_state`. Note the word "can": not every control has both.

Evaluation depends on which of three kinds the control is:

- **Automatic**, such as `sso_enabled`: a check compares the current value with the recommended one, unless an attestation (a person's recorded statement about the control) is in effect.
- **Manual**, such as `oauth_conditional_access`: a person decides, because Anthropic cannot read the setting.
- **Information-only**, such as `allowed_invite_domains`: no recommended value exists, so the control is reported without a rating.